The `mcp-proxy` log of the install you just deployed is the one that counts when you add another install to an existing Claude Enterprise MCP tunnel. `mcp-proxy` is the proxy in each install's tunnel stack. Have a member of the organization ask Claude to use one of the connector's tools, then read this install's log. Repeat the test until that log shows `request completed` with status `200` or `202`.